**Execution model of the headers helper**

The headers helper, set with `headersHelper` on a managed MCP server in Claude Desktop on 3P, is an executable that prints request headers. It follows the `inferenceCredentialHelper` execution model with three differences: it has a 30-second time limit, it gets no `CLAUDE_HELPER_CONTEXT`, and it can't prompt for input. Its reach is limited as well. The helper applies only to servers provisioned through managed configuration, and it never replaces the `Authorization` header on `oauth` entries.